A QA engineer on a MacBook has a test harness that drives an interactive command-line program by opening a terminal of its own and typing into it. She wants it to run inside a sandbox, and it needs permission to allocate that terminal.

Anthropic Sandbox Runtime (srt) has the `allowPty` option for this. It is macOS only, a boolean, and false by default. Turning it on allows pseudo-terminal (pty) operations, which a command that allocates a pty of its own needs. The seatbelt profile, the macOS sandbox's rule set, then carries `(allow pseudo-tty)` plus read, write and `ioctl` on `/dev/ptmx` and `/dev/ttys*`.

```json
"allowPty": true
```

If her teammates share the same settings on Linux or Windows, the line does nothing for them, because srt does not read `allowPty` on those platforms.